**Production config as the eval's reference point**

Production config is the setup that a Claude API application actually ships with, and the eval's config must match it. The check is a diff of the system prompt, tool definitions, model version, sampling parameters and scaffolding. The eval runner must also call the app's real entry point. A re-implemented call gives no warning when it diverges: it silently measures a different setup.